Unread mail that needs triage, long threads that need a summary and messages that need a reply are the jobs Anthropic lists for its add-in in Outlook. A drafted reply can sound like the user, but only if the user allows Claude to learn their voice. The add-in that does this work is Claude for Outlook, generally available on all paid plans.